**The tunnel's page as the reference for two setup errors**

The tunnel's page, which an Owner opens from **Organization settings > Tunnels** in claude.ai, is what you compare against for two MCP tunnel setup errors in Claude Enterprise. For a 404 with `Tunnel not found`, compare the tunnel ID and correct yours if it differs. For `Each tunnel has its own domain`, compare the ID and the domain, and correct whichever is wrong. If both match on that second error, setup stored a wrong value, and the stored domain or ID needs correcting.